**What do I pass for `rtcRef` in TestDino's manual-run tools?**

`rtcRef` is the parameter that points at a test case within a manual run, and the testdino-manual-runs skill in the TestDino plugin names three acceptable values. It can be the run test case row ID, a case key such as `TC-156`, or the underlying test case ID.

Any one of the three will do. In a request such as "mark TC-156 as passed in RUN-12", the key `TC-156` serves as the `rtcRef`, and `RUN-12` serves as the `runId` that identifies the run. The skill also has Claude call `list_run_test_cases` before it changes any individual case.